Two different 400 errors in Claude Managed Agents trace back to an environment's network policy. If the error appears while a session is being created and it names blocked hosts, the agent declares MCP servers that were not allowed; setting `allow_mcp_servers: true` or adding each server domain to `allowed_hosts` resolves it. If the failing request uses `packages`, the missing piece is `allow_package_managers: true`. The policy behind both failures is the deny-by-default one, selected with `"type": "limited"` in the `networking` block.